**Q: Total beginner question. Some prompts my users send Claude are trivial and others need real reasoning. Do I have to decide for each one how much it should think?**

Adaptive thinking handles that decision. It's the thinking mode in which Claude determines when to think and how much. On Claude Sonnet 5.5, for example, it's the default.

You can still steer it in two ways. One is prompting. The other is the effort parameter, `output_config.effort` in the Messages API, which in adaptive mode affects how often and how deeply Claude thinks. Where adaptive thinking is available, effort is the recommended control for thinking depth. Just don't pass `adaptive` as the effort value, since it's a thinking mode and not a level.